The media events of the Zoom Meeting SDK Web Component View come in three pairs. For audio, `active-speaker` reports the current active speaker and `audio-statistic-data-change` carries audio stats. For video, `video-active-change` fires when video state changed and `video-statistic-data-change` carries video stats. For screen sharing, there are `active-share-change` and `share-statistic-data-change`. The Component View skill of the partner-built Zoom plugin in anthropics/knowledge-work-plugins subscribes to each with `client.on`.

```javascript
client.on('active-speaker', (payload) => {
  console.log('Active speaker:', payload);
});

client.on('video-active-change', (payload) => {
  console.log('Video active:', payload);
});
```